**Compliance review cases, Google-managed controls and storage webhooks in the Anthropic C# SDK**

Compliance review cases, notices and items became supported in the Anthropic C# SDK on 2026-11-24, the day that Google-managed data controls arrived for both user profiles and Google Cloud projects; that release was 13.14.0. One day earlier, 13.13.0 had introduced webhook events that signal when external storage fails and when it recovers. The feature that 13.13.0 added to the Admin API, in beta, is named External Storage.